The workflow printout is the only route to the text of a dynamic workflow in Claude Managed Agents (beta): the agent that wrote the workflow is asked to print it. That request is a paid turn in the session, so anyone acting on another person's session states the cost and gets approval first, unless an earlier approval already covers it. Timing matters as well. The request goes out after the work is finished, meaning that every run has ended and the session is idle with stop reason `end_turn`.